A game studio's build assistant exists in several languages, and each version has a home-made loop that executes whichever tool Claude asks for. The tools come from a local Model Context Protocol (MCP) server. The team already converts them with the Anthropic SDK's client-side MCP helpers, which turn MCP tools into Claude API tools.

Those converted tools are meant for the SDK's tool runner, which handles tool execution automatically and can take over from the hand-built loops. It sits under the beta messages namespace, and its name follows each language's conventions:

| Language | Tool runner |
| --- | --- |
| Python | `client.beta.messages.tool_runner()` |
| TypeScript | `client.beta.messages.toolRunner()` |
| Java | `client.beta().messages().toolRunner()` |
| PHP | `$client->beta->messages->toolRunner()` |
| C# | `client.Beta.Messages.ToolRunner()` |
| Go | `client.Beta.Messages.NewToolRunner()` |

In Python, the converted list goes in the runner's `tools` argument, and `await runner.until_done()` returns the final message.